Raj, an engineer on a customer-support platform, gave his agents a tool for checking their mailbox. Half of their turns now go to checking an empty mailbox, and urgent notes still sit unread while an agent is busy with other calls.

The Claude Cookbook's async multi-agent orchestration recipe (Python SDK with asyncio) removes the checking step through inline delivery. After a turn's tool calls have run, the loop drains the agent's inbox from the `hub`, the shared message store, and appends the rendered text to the last tool result:

```python
inbox = hub.drain(name)
if results:
    results[-1]["content"] += hub.render(inbox)  # ← the key line
messages.append({"role": "user", "content": results})
```

`results` is the list of `tool_result` blocks for that turn, `drain` empties the inbox, and `render` formats the messages as text. Agents never poll, because pending messages ride along with whatever tool they just called. Raj can delete his mailbox tool.